**policy-monitor's closing decision tree**

`policy-monitor`, the AI policy drift skill in the `ai-governance-legal` plugin (anthropics/claude-for-legal), ends with a next-steps decision tree as defined in the `## Outputs` part of the plugin's `CLAUDE.md`. The tree has five default branches: draft the X, escalate, get more facts, watch and wait, and something else. These are "a starting point, not a lock-in", and Claude customizes them to what the skill just produced. The lawyer picks the branch.